The social-content-engine skill in Anthropic's small-business plugin gives Claude a routine against caption voice drift, the slide from an owner's tone into generic marketing copy over a long run of captions. Before drafting, Claude anchors on 2–3 voice markers from the brief, for example "casual, friendly, uses light humor". It re-reads the first draft caption before writing each new one. If the owner flags a voice mismatch on any caption, Claude re-reads that caption and flags it as the recalibration point for the remaining drafts.